Halfway through registering her company's agents on the login server, an engineer at a kayak rental platform wonders whether one entry is enough.

It takes two. In Keycloak, a self-hosted Claude Managed Agents deployment that signs workload authorization grants appears as both an identity provider and a client.

The identity provider has the type **JWT Authorization Grant** and uses the deployment's issuer URL. She turns off **Use JWKS URL** and pastes the deployment's key set into **Validating public key**.

The client comes next. Its ID can't be the deployment's issuer URL, so she picks a different name, such as `kayak-agents`. She then allows the provider that she just added on this client. The client also needs **Client authentication** on and **JWT Authorization Grant** as its only flow.